"Did we pay for those twelve failed attempts?" asks a nonprofit that uses a grant-writing tool and covers its own Claude usage. The tool's logs say only "request failed", so the developer can't answer or investigate.

With linked billing, a Claude Platform OAuth beta that lets requests bill a customer's Claude organization, a request that the Claude API refuses before Claude starts a reply bills no one. If the twelve requests were refused at that stage, neither the nonprofit nor the tool's maker was charged.

The logging needs two additions for each refused request: the whole `error.message` and the request ID. The ID is in the `request-id` header on `/v1/messages` and in `x-request-id` on `/v1/chat/completions`, except that a `401` for an access token uses `request-id` on both. A refused request's ID is what you send to Anthropic support when you can't explain a refusal.